`request()` is a method on the Anthropic PHP SDK client for calling undocumented endpoints. It retains authentication, retries and the client's other features. The named arguments `method` and `path` are strings, such as `'post'` and `'/undocumented/endpoint'`, while `query`, `headers` and `body` are arrays.

```php
$client = new Client();

$response = $client->request(
    method: 'post',
    path: '/undocumented/endpoint',
    query: ['dog' => 'woof'],
    headers: ['useful-header' => 'interesting-value'],
    body: ['hello' => 'world']
);
```